`inferenceGatewayOidcAuthFlow` set to `broker` makes Claude Desktop on 3P sign in to the gateway's identity provider through Web Account Manager on Windows or Company Portal on macOS. It does not work on Linux. The broker can satisfy Conditional Access device and token-protection policies. It needs Microsoft Entra ID, the redirect URIs for the Entra ID application registration added, and the `issuer` in `inferenceGatewayOidc` set to:

```
https://login.microsoftonline.com/{tenant-id}/v2.0
```

Both keys are deprecated but keep working, with no end date set.